A project manager at a law firm has a loosely worded question that might touch several Consilio engagements. She is unsure which one holds the answer, and she wants to check whatever comes back against the original records.

The Claude marketplace listing for Aurora, a read-only connector to Consilio data, describes a capability for this that it calls AI-powered investigations. According to the listing, these let Claude follow an answer across matters, workspaces and documents in a single conversation. The listing also says that ambiguous queries are automatically narrowed to the right context, which addresses her uncertainty about where to look. For verification, it states that a direct source URL is cited on every record. She can put her question to Claude in one conversation and open the cited URL for any record she wants to read herself.